**Q: Is there any way to notice if someone edits configuration files in the middle of an agent session, and maybe stop the change? I'm new to hooks in the Claude Agent SDK for TypeScript.**

Use the `ConfigChange` hook event. A hook lets your code respond when a particular event fires, and this one fires when configuration files change during a session. The Claude Agent SDK for TypeScript added it in version 0.2.49.

The event serves both of your goals. It enables enterprise security auditing of configuration changes, and it allows optional blocking of settings changes. Because blocking is optional, a hook can be used just to record changes, or it can also block them.